A price list shows what each token costs on the Claude API, but it leaves two things out. You pay for attempts that fail as well as for those that succeed. A stronger model may also need less work to reach a result, which can cancel much of its higher per-token rate. Both effects appear when Claude models are ranked by cost per completed task, so use that figure when choosing or switching models.